**Mounting a file in the code execution sandbox (Claude API)**

Code execution combined with the Files API replaces inlining of large tables and artifacts in a Claude API prompt. The file is mounted, the model computes on it inside the sandbox, and only the answer enters the context. The approach has a clear skip condition: a task with nothing to extract or compute gains nothing, because the sandbox round-trip then only adds tokens. Container time is a second cost, billed hourly once a free allowance is exceeded.